Every afternoon, a backend developer opens a pull request, a proposed set of code changes, and then waits for a teammate to look at it. By the time comments arrive he has moved to another task and lost the thread. He wonders how much shorter an automated reviewer could make that wait.

One published figure comes from Anthropic's customer case study on cubic, a code review platform powered by Claude. The case study reported that cubic delivered a first review in 2 minutes instead of 2 hours, which it described as a 60x faster feedback cycle. The arithmetic is direct: 2 hours is 120 minutes, and 120 divided by 2 is 60. The figure measures the time until the first review arrives. The case study reported overall shipping speed separately, as 28% faster after two weeks of use.